Claude Fable 5.2 at its `low` setting outperforms past models at `low` on coding evaluations. In Anthropic's testing, its result at that level came close to what Claude Fable 5.1 achieved with higher effort. Effort is the setting that determines how much the model thinks, how many tool calls it makes, and how much time and how many tokens a turn takes, and `low` is the least of its five levels. The comparison concerns coding evaluations specifically.